**Q: To rotate the encryption key on a Claude API Workspace, I just create a new key configuration and point the Workspace at it, right?**

No, repointing isn't possible. A Workspace's `external_key_id`, the ID of its customer-managed encryption key (CMEK) configuration, is write-once. Once a key is attached, for example in the Create Workspace request (`POST /v1/organizations/workspaces`), it cannot be detached or replaced with another.

Rotation happens on the cloud side instead. Rotate the underlying key on your cloud KMS, and the key material changes while the Workspace keeps the same `external_key_id` it had before.